**The Postman plugin for Claude**

The Postman plugin is listed in the Claude plugin marketplace on claude.com, and its purpose is to let a user work with Postman from their agent. According to the listing, that work spans six activities. An agent can bootstrap a repository's Postman setup. It can mock an API before the API is implemented, meaning that it provides a stand-in while the real service does not yet exist. It can run collection and governance checks in CI (continuous integration), monitor a live endpoint, deploy and debug Postman Flows, and publish generated API documentation.

Six named components come with the plugin, each described by the situations in which it should be used: ai-readiness, api-discovery, api-documentation, api-engineer, api-mocking and api-monitoring. A seventh item, SessionStart, is described by its timing instead, since it runs when a session starts.

Among these components, ai-readiness is the one concerned with AI agents as the users of an API. It applies when a team is assessing or improving how well agents can do three things with that API: discover it, call it, and recover from errors. It works on something the team already has, either an existing Postman collection or an OpenAPI spec, and it scores that artifact. A team asking whether an agent could find its API and handle a failed call would turn to ai-readiness.